**What's a safe way to export one session's workspace on Docker Compose without modifying it? We're restoring self-hosted Claude Managed Agents.**

Mount the volume read-only in a throwaway container. Workspace volumes are named `<project>-ws-<session-id>`, and both variables come from that name:

```bash
project=<project>
session=<session-id>
docker volume inspect "$project-ws-$session" >/dev/null &&
docker run --rm --pull never --user 0 --entrypoint tar \
  --mount "type=volume,source=$project-ws-$session,target=/workspace,readonly" \
  "$project-sandbox" -C /workspace -cf - . > "workspace-$session.tar"
```

The copy runs only if the `inspect` step succeeds. It uses the `<project>-sandbox` image with `tar` as the entrypoint and writes `workspace-<session-id>.tar`. Confirm the contents with `tar -tf`. Since an agent produced these files, extract them into an empty directory and never run `git` there, even via an editor or shell prompt.